**`client.beta.messages.batches.create`, `retrieve` and `cancel`** are beta message batch methods in the Anthropic TypeScript SDK, and all three return a `BetaMessageBatch`. `create` sends POST /v1/messages/batches with only a parameters object. `retrieve` sends GET /v1/messages/batches/{message_batch_id}, and `cancel` sends POST /v1/messages/batches/{message_batch_id}/cancel. Those last two take the batch's ID, `messageBatchID`, as the first argument.

```ts
client.beta.messages.batches.create({ ...params })
client.beta.messages.batches.retrieve(messageBatchID, { ...params })
client.beta.messages.batches.cancel(messageBatchID, { ...params })
// each -> BetaMessageBatch
```